**Code review: an agent loop that mishandles a taken-over turn**

The agent under review calls the Claude API with Resumable Messages (beta) and server-side fallback, so a fallback model can take over when Claude refuses. A `fallback` block in the `assistant` message marks where that happened. The loop's logic, in pseudocode:

```text
for each tool call in the assistant message that has no result:
    run the tool
delete unanswered tool calls from the history
send the next request without the beta header
```

**Comment 1: the loop runs calls it must leave alone.** A tool call that has no result and sits ahead of a `fallback` block in the same `assistant` message is a skipped call. Don't execute it. The loop needs to check each call's position relative to the `fallback` block before it runs anything.

**Comment 2: the deletion is both unneeded and wrong.** The API itself skips every such call, so the history needs no cleanup for it. The rule after a fallback is to send each complete block back as received, and a complete tool call block is covered by that rule.

**Comment 3: the header was dropped.** Requests that follow a fallback have to keep the `resumption-2026-10-08` beta header.

A corrected outline:

```text
for each tool call in the assistant message that has no result:
    if a fallback block comes later in the same message:
        do not run it
    else:
        run the tool
keep every complete block as received
send the next request with resumption-2026-10-08
```